The spec for Rafael's invitation flow changes several times a week, and the prototype lags behind until someone asks him to rebuild it. He has a sticky note reminding him to check every morning.

A scheduled task in Claude Cowork replaces the note. He creates one by typing `/schedule` in the prompt or by opening Scheduled in the Cowork sidebar, and sets his customized `/design-handoff` skill (from the Design plugin) to rebuild from whatever is in the folder:

```
/schedule Weekdays at 7am, check Prototypes/Invite-Flow for changes and re-run /design-handoff, rebuilding prototype/index.html and bumping the version stamp.
```

Each weekday at 7am, the task checks the project folder for spec or library changes, re-runs the skill and rebuilds the clickable HTML with a bumped version stamp.